**A debugging conversation: the tool call that never closed**

Two engineers are looking at a streaming agent built on the Claude API with `claude-opus-5-6`. Its tools use strict tool use, meaning `strict: true` is set so that Claude's tool inputs follow each tool's schema.

*Junior:* The stream opened a block for a tool call and never closed it. Claude was planning three calls, and I only got the first one.

*Senior:* What was `stop_reason`?

*Junior:* `max_tokens`.

*Senior:* Then the response stopped early. When that happens, a strict call that doesn't match its schema is dropped, and every call after it goes too. On a stream, the dropped call's block can be left open, which is what you saw.

*Junior:* The token count was below my limit, though.

*Senior:* A response cut off this way can end before it reaches the limit. What comes back may be short, incomplete or even empty. Retry with a larger `max_tokens`.

*Junior:* How much larger?

*Senior:* Estimate the output you expect, thinking included, and allow roughly double. Thinking tokens are charged against that limit, many models think by default, and output that never appears in the response can count as well.

*Junior:* Can I at least run the first call, since it looks complete?

*Senior:* No. Run tools only when the stop reason is `tool_use`. Under any other stop reason the input might not match the schema. Even a match proves little: after a stop sequence, a refusal or the context window limit, the response can retain a cut-off call that fits the schema while one of its values is incomplete. JSON outputs have a parallel rule, where you parse only on `end_turn`.